**Stopping repeated messages in a live feed**

Players of a text adventure game see the narrator's last paragraph printed twice whenever the Go backend reconnects. The narrator is a Claude Managed Agents session (beta, under `client.Beta.Sessions`), and the backend prints everything the reopened stream delivers.

The fix is a set of event IDs already seen. After opening `stream` with `StreamEvents` and filling `seenEventIDs` from the session's listed history, the backend filters the live events:

```go
for stream.Next() {
    event := stream.Current()
    if _, seen := seenEventIDs[event.ID]; seen {
        continue
    }
    seenEventIDs[event.ID] = struct{}{}
    switch event := event.AsAny().(type) {
    case anthropic.BetaManagedAgentsAgentMessageEvent:
        for _, block := range event.Content {
            fmt.Print(block.Text)
        }
    }
}
if err := stream.Err(); err != nil {
    panic(err)
}
```

Known IDs are skipped and new ones join the set. `AsAny()` allows a type switch on the concrete event, and `stream.Err()` is checked after the loop. A full loop also needs a case that exits when the turn ends.